Suppose a platform built on the Claude API has Example Corp as a customer, and many Example Corp employees send requests through it. The number of registrations needed is one, for the company, and not one per employee. That single record is the customer's user profile, and its ID goes in the `anthropic-user-profile-id` header on each request served for Example Corp.